**Q: I want to limit advisor calls and their token length, and maybe use caching. Does that affect which Claude API I should build on?**

It does. The advisor, a beta feature in which your executor model consults a stronger model mid-generation, has different controls in its two homes. The Messages API advisor tool, type `advisor_20260301` in the request's `tools`, takes `max_uses`, `max_tokens` and caching options. Claude Managed Agents enables the advisor through the agent's `multiagent` block instead:

```
"advisor": {"type": "enabled", "model": ...}
```

That setting has no `max_uses`, no `max_tokens` and no `caching` option. If your design depends on any of the three, the Messages API, called with the beta header `advisor-tool-2026-03-01`, is where they exist.